Enable API Key (`POST /v1/organizations/api_keys/{api_key_id}/enable`) in the Claude API turns disabled API keys back on, with an exception for Admin API keys. If the disabled key is an Admin API key, this endpoint is not the way to reactivate it. The Console is the only place where a disabled Admin API key can be turned back on.